Each night, a recipe website reprocesses thousands of saved assistant conversations in bulk with `claude-opus-5-6` to tag dishes by cuisine. The nightly job reuses the message builder from the live chat, which stamps `"status": "completed"` on every tool reply.

That stamp has to come off for the bulk job. In batch processing on Claude Platform, a `tool_result` block can't have a `status` field at all. The restriction covers every value: `completed` and `failed` as well as `running`, the value that async tools use to answer a slow call right away and send its output later.

Equivalent forms exist for calls that have ended. A block with neither `status` nor `is_error` means the same as `completed`, and `is_error: true` means the same as `failed`. A successful result for a batch request looks like this JSON:

```json
{ "type": "tool_result", "tool_use_id": "toolu_01", "content": "Ingredients: basmati rice, saffron, lamb." }
```